**The parts of an action template in the email-agent demo**

Anthropic's claude-agent-sdk-demos repository contains an email-agent demo, an email client powered by Claude and intended for local development only. Its action-creator skill teaches Claude to write action templates: TypeScript files that define an operation a user runs by clicking a button in the chat. Each file exports a `config` object and a `handler` function.

Three types describe these parts, and they come from one import line:

```typescript
import type { ActionTemplate, ActionContext, ActionResult } from "../types";
```

`ActionTemplate` covers the template's metadata and its parameter schema. `ActionContext` is the runtime context that carries all of the handler's capabilities. `ActionResult` is the type that the handler function returns.

Inside the config, `parameterSchema` defines the inputs in JSON Schema. The top level has `type: "object"` and a `properties` map. Every parameter in the map has a `type` (string, number or boolean) and a `description`. A parameter may also carry a `default`, or an `enum` list that acts as a dropdown. A `required` array names the parameters that must be supplied.

At the other end of the handler, the skill says always to return an `ActionResult`. Only `success`, a boolean, and `message`, a human-readable string, are required:

```typescript
return {
  success: true,                          // Required: boolean
  message: "Human-readable result",       // Required: string
  data: { key: "value" },                // Optional: structured data
  suggestedActions: [],                   // Optional: follow-up actions
  refreshInbox: true                      // Optional: refresh inbox
};
```

When Claude creates the file with the Write tool, the skill expects five things in it: proper imports from "../types", a config specific to the user rather than generic, a parameter schema with all required fields, a handler with error handling, and clear success and failure messages.